**For hard planning tasks I want Claude to think adaptively and also work at high effort. Can a single Rust request ask for both?**

Yes. The Claude API Rust SDK (in beta) gives each its own setter, and they chain on the same `MessageCreateParams`:

```rust
let params = params
    .thinking(ThinkingConfigAdaptive::new().display(ThinkingDisplayMode::Summarized))
    .output_config(OutputConfig::new().effort(EffortLevel::High));
let message = client.messages().create(params).await?;
```

`.thinking(...)` turns on adaptive thinking and asks for it in summarized form, while `.output_config(...)` carries the effort level. All four types come from `anthropic::types::messages`. One caution: the thinking and effort settings that are accepted depend on the model, so check what your model supports before reusing this combination with a different model ID.